**Message sub-paths in the Zoom Team Chat API**

`/emoji_reactions`, `/status` and `/thread` are the three sub-paths below `/chat/users/{userId}/messages/{messageId}` in the Zoom Team Chat API. The first reacts to a chat message, the second marks the message read or unread, and the third retrieves a thread. The Zoom plugin in anthropics/knowledge-work-plugins lists them in `team-chat.md` with these methods and operation IDs:

```
PATCH /chat/users/{userId}/messages/{messageId}/emoji_reactions  reactMessage
PATCH /chat/users/{userId}/messages/{messageId}/status           markMessage
GET   /chat/users/{userId}/messages/{messageId}/thread           retrieveThread
```